Students on a free plan get a limited amount of help from a thesis-formatting agent. The developer would like each session to stop once it has consumed its allowance, and looks for a spending cap to set at session creation.

Claude Managed Agents on Amazon Bedrock (beta) has no session budgets, so the limit has to live in the application. What the platform supplies is a `usage` field on each session (`Usage` in C# and Go). The app reads the session through the SDK's sessions resource, which is `client.beta.sessions` in Python, records the `usage` values, and compares them with the student's allowance. Guides written for the Claude API describe session budgets, but that feature doesn't carry over to Amazon Bedrock, and tracking `usage` is the replacement.